The MCP connector brings one risk under Claude Opus 5.6's append-only rule. If the connector runs without a pinned tool list, an MCP server that changes its tools can cause the prefix check to fail. That check confirms that `system`, `tools`, and earlier messages ahead of a resent thinking block are unchanged, and by default a failure returns a 400 error. Pinning MCP tool lists, a beta feature, is the migration step that addresses this.